**Q: Is programmatic tool calling only on the Claude API? And I figured every Claude model had it, so can I use Haiku 4.5?**

Programmatic tool calling, the feature in which Claude writes a script that calls your tools and the code execution tool runs it in a container, is available in three places: the Claude API, Claude Platform on AWS, and Microsoft Foundry deployments hosted on Anthropic.

Model support isn't universal. Claude Haiku 4.5 doesn't support the feature, so an agent on that model can't use it. Claude Sonnet 5 (`claude-sonnet-5`) ran it in a Claude Academy demo recorded in September 2026. Confirm both your platform and your model before changing your tool loop.